**Every Voyage AI setup snippet I find starts with "create a key in Atlas", but ours never came from Atlas. Which doc is meant for us?**

If your application holds an API key from the Voyage AI platform, look in the MongoDB documentation for the guide titled "Migrate your applications to use the Atlas Embedding and Reranking API". It is at https://www.mongodb.com/docs/voyageai/tutorials/migrate-to-atlas/.

The snippets you found assume a different credential: a model API key generated in a MongoDB Atlas project. Those Atlas keys are the ones that work with `ai.mongodb.com`, except keys scoped to a geography, which use that geography's endpoint. Read the migration guide before applying Atlas-based examples to an app that still uses a Voyage AI platform key.